**Postmortem: every staging request to the Claude API failed authentication**

*Setting.* An inference service reaches the Claude API through Workload Identity Federation. SPIRE issues the service a JWT-SVID (a signed JWT carrying its SPIFFE ID), and Anthropic trades that token for an access token. The team copied its production setup to a new staging trust domain and deployed the SDK integration immediately.

*Symptom.* Each exchange came back as `401` `authentication_error` with the message `Authentication failed`. That response is opaque, so the application logs explained nothing. The deny reason appears in the Claude Console, on the authentication history page at `https://platform.claude.com/keys/workload-identity?tab=history`.

*First finding.* The staging rule pointed at the production federation issuer. Signing keys and the OIDC Discovery Provider are separate for every SPIRE trust domain, so a rule belongs with the issuer that owns the SPIFFE IDs it matches. The team registered a staging issuer and bound the rule to it.

*Second finding.* Exchanges still failed, so an engineer fetched a token from SPIRE Agent and decoded it. `sub` held the workload's SPIFFE ID and `aud` contained `https://api.anthropic.com`, both as required. `iss` did not equal the registered OIDC Discovery Provider URL, because SPIRE Server's `jwt_issuer` still carried an old hostname. This mismatch is the most common SPIRE-side cause of the error.

*Resolution.* Once `jwt_issuer` was corrected, the exchange returned an `access_token` beginning with `sk-ant-oat01-`.

*Process change.* The team now follows the recommended sequence. It pulls a JWT-SVID straight from SPIRE Agent, compares `iss`, `sub` and `aud` with the federation rule, and only then integrates the SDK and runs the sample. A workload on a SPIFFE implementation other than SPIRE gets the same check, using that product's CLI or Workload API client to fetch the token.